**Matching a money question to the Copilot Money connector's tool groups**

Once the Copilot Money connector links Claude to a user's Copilot Money personal finance app, questions are answered from that user's own data. This guide sorts common topics by the group of tools, the connector's named retrieval operations, that covers them.

**If the question is about spending in a category,** such as "How much did I spend on dining last month?", look to the five spending category tools: `get-categories`, `get-category-monthly-spent`, `get-categories-monthly-spent`, `get-category-key-metrics`, and `get-categories-aggregated-key-metrics`.

**When the topic is a repeating charge,** for example which subscriptions renewed this week, four tools deal with recurring items: `get-recurrings`, `get-recurring-payments`, `get-recurring-key-metrics`, and `get-recurring-aggregated-key-metrics`.

**For a portfolio question,** nine investment tools apply. Holdings appear in `get-investment-holdings`, `get-investment-aggregated-holdings`, and `get-investment-holding-price-history`. Performance and benchmarks appear in `get-investment-performance`, `get-investment-benchmarks`, and `get-investment-benchmark-performance`. The remaining three are `get-investment-allocation`, `get-investment-balance-history`, and `get-investment-top-movers`.

**Should the request involve an edit,** such as moving a transaction to another category or raising a budget, the connector cannot help at present. It is currently read-only, so transactions, categories, and budgets can be viewed through it but not changed.